Hannah, a technical writer who also maintains her company's docs site code, has had one Claude Code session open all day. She wants a quick routine for tidying it up, and some proof that the tidying did anything.

A three-step check handles the context, which is Claude's finite working memory:

1. Run `/context` and find what takes up the most space. The output shows the context size, the largest categories and a visual breakdown.
2. Choose by what comes next. If Hannah is continuing the same feature, she runs `/compact`, which summarizes the work so far but can lose details. If she is starting something new, she runs `/clear`, which removes everything and keeps no memory of the previous session.
3. Run `/context` again to see what changed.

Comparing the two readings gives her the evidence she wanted.